A parser tested only against refusals seen so far can break on Claude Platform for two reasons: a model may return a category that an application hasn't yet observed from it, and the list of categories can grow. Handling every known value and tolerating unknown ones avoids both problems. The work is done once, because identical values appear in `refusal_stop_details.category` on `messages`, in `stop_details.category` on a Managed Agents idle event, and in `trigger.category` on a `fallback` block.